The Productive connector for Claude covers budgeting and finances in a workspace on Productive, an agency management platform. For four record types, namely invoices, expenses, payments and purchase orders, its marketplace listing names two actions: read and create. The connector can also check budget status and margin status.